A platform that offers Claude-based meeting notes to many businesses is comparing two customer setups. In one AWS account the roles expect a string with two IDs in it, in another a string with one, and the developer suspects a typo.

Both forms are defined by the CloudFormation template for an Enterprise Frontier Safeguards (EFS) customer-held Amazon S3 bucket. The string is the external ID, a value that Anthropic must present when it assumes any of the template's IAM roles. The trust policies choose it like this:

```yaml
sts:ExternalId: {"Fn::If": [HasUserProfileId, {"Fn::Sub": "anthropic-efs:${OrganizationId}:${UserProfileId}"}, {"Fn::Sub": "anthropic-efs:${OrganizationId}"}]}
```

When the stack is given a user profile ID, the required value is `anthropic-efs:${OrganizationId}:${UserProfileId}`. Without one, it is `anthropic-efs:${OrganizationId}`. The developer's check is whether each stack received a user profile ID, because that decides which form its seven roles require.